**How to check an announcement before approving it in the Slack plugin**

When the `draft-announcement` command of the partner-built Slack plugin (anthropics/knowledge-work-plugins on GitHub) shows a composed announcement, the user decides whether it is ready. The practices that the command gives Claude for writing the text also work as a checklist for that review.

1. **Read the first line alone.** The command calls for a clear, descriptive opening line that works as a headline, so the line should say what the announcement is about.
2. **Find the main point.** The most important information is supposed to lead the message. If it appears near the bottom, the point has been buried, which the command warns against.
3. **Count the sentences in each paragraph.** The limit is 2-3 sentences, and a longer paragraph breaks the command's rule on keeping paragraphs short.
4. **Look for lists written as prose.** Lists of items and action steps belong in bullet points.
5. **Check the ending.** A clear call to action or next step should close the message if one applies. An announcement that asks nothing of its readers may not need one.

If any check fails, the user can ask for a change before approving.

Approval triggers the step that touches the Slack workspace. Claude is instructed to look up the target channel's ID by calling `slack_search_channels`, and then to call `slack_send_message_draft`, which creates the draft in Slack. The lookup comes first and the draft second.